**We ship an iOS app that calls Claude through App Attest and want to move to a Claude Fable model. Anything to do beyond changing the model?**

Review your App Store privacy details. On January 5, 2027, Anthropic extended App Attest access so that iOS and macOS apps using it could call Claude Opus 5.6 and Claude Fable models, which covers the move you're planning. Those models require 30-day data retention, and for that reason any app that uses one should have its App Store privacy details checked.

The same advice applies if you choose Claude Opus 5.6 instead, or if you also have a macOS build that calls either model family through App Attest.